An operations manager at a cleaning products brand is preparing a new campaign. He needs the web address for each store his customers can share purchases from, and he wants to turn one store off and limit who is shown another.

The Subtotal: For Brands plugin lets him handle this from Claude. It shows which retailers are enabled for his account, together with their Subtotal Link URLs; Subtotal Link is the place where a brand's retailers appear. He can enable or disable a retailer and control who sees it in Subtotal Link. Looking up the enabled retailers only reads data, while enabling or disabling one changes the account, and the plugin's listing says that tools which change an account are marked as write actions. He needs a Subtotal account with an active plan to connect.